An old certificate authority (CA) can still be in use by a Claude Enterprise MCP tunnel proxy without the fingerprint command printing it. During a leak check, add its fingerprint from your records to the list of expected CAs in two cases. First, a CA replacement failed or isn't finished, or a CA was lost, and a proxy, including one on an added host, might still serve the old server certificate. Second, an install that has ever connected to the tunnel prints nothing, or prints a fingerprint that an Owner doesn't find under **Certificates**.